**Q: I sometimes launch Claude Code with `DISABLE_AUTO_COMPACT` set. I figured that only touches regular auto-compaction, so will my conversation still get summarized if I walk away for an hour?**

It won't. The environment variable `DISABLE_AUTO_COMPACT` is also the per-session override for idle compaction, the feature that replaces a long conversation with a summary after you've stepped away. In a session where the variable applies, both auto-compaction and idle compaction are off. If you want to stop idle compaction without using that variable, set `"idleCompaction": false` in settings.json on Claude Code v2.1.290 or later, which also stops the automatic summary on resume.